**Worked example: a release handled with the Firebase plugin for Claude Code**

Suppose a developer maintains an app whose backend runs on Google Firebase and has installed the Firebase plugin from the Claude plugin marketplace. The listing says the plugin lets her work with Firestore databases, manage authentication users, deploy cloud functions, configure hosting and access storage, all from her development environment. One release day could use it as follows.

**Before shipping.** The release depends on a Firebase service the project has not used yet, so she runs `firebase:init`, the built-in prompt for setting up services. She has also edited her security rules, and she checks them with the plugin's security rules validation. Its project configuration tools cover the remaining setup.

**Shipping.** To deploy resources she uses a second built-in prompt, `firebase:deploy`.

**Afterwards.** Several of the plugin's key capabilities come into play once the release is live. Cloud Functions log retrieval shows her what the functions logged. The built-in prompt `crashlytics:connect` gives her access to crash data, and Crashlytics issue tracking lets her follow the issues reported there. If a setting needs changing, Remote Config template management is available. Should a test account need attention, she turns to user authentication management, and she can send a notification through Cloud Messaging.

Across the day she used all three built-in prompts that the listing names: `firebase:init` for setup, `firebase:deploy` for deployment and `crashlytics:connect` for crash data.